# Reading run outcomes for Claude Code cloud scheduled tasks

Every run of a Claude Code cloud scheduled task (a saved prompt that runs automatically in the cloud, formerly called a routine, in research preview) is a session. Finished runs are listed under **History** on the task's detail page. The rows and the **Status** filter use slightly different words for the same three outcomes.

| End of the History row | Name in the Status filter | Meaning |
| :- | :- | :- |
| neither word | **Succeeded** | The session ended and Claude Code reported no failure |
| **Error** | **Failed** | The session didn't finish normally |
| **Cancelled** | **Cancelled** | The run didn't fail, and its session was archived |

An outcome records how the session ended. Whether Claude finished the work that the prompt describes is a separate question, and the run's transcript answers it.

**Succeeded** is the outcome most easily misread. A blocked network request, a missing connector tool, or work that Claude couldn't complete shows up in the transcript and leaves no mark on the row.

**Failed** covers several cases: the session stopped unexpectedly, it ended on an error, or it was archived before the run started.

**Cancelled** can appear after the fact. Archiving the session of a run that succeeded turns that run into **Cancelled**, and the task itself needs no change.

To read the transcript, click the run. It opens as a full session in which you can see what Claude did, review the changes, create a pull request, or continue the conversation. The **⋯** menu next to the session title offers rename, archive, and delete for that run's session.